**New to Claude Tag here. So far I've only asked it little trivia-type questions. What should I really be using it for?**

Treat Claude Tag as you would a colleague. That habit has three parts. First, ask it in the place where you would ask a person. Second, give it real jobs to finish, meaning the kind of work you would otherwise do yourself or hand to a teammate. Third, correct it as it works. A useful test is to look at your own to-do list: a task you were about to do or delegate is a candidate. Because Claude Tag can already read the channels it is in, it starts such jobs from your team's context.